Kwame is writing a backend job that will manage Zoom meetings for his logistics company. He has a client ID, a client secret and an account ID, and he needs to turn them into something that authorizes API calls.

What he needs is a Zoom Server-to-Server OAuth access token. The `build-zoom-rest-api-app` skill in the Zoom plugin (Anthropic's knowledge-work-plugins repository) shows the request:

```bash
curl -X POST "https://zoom.us/oauth/token" \
  -H "Authorization: Basic $(echo -n 'CLIENT_ID:CLIENT_SECRET' | base64)" \
  -H "Content-Type: application/x-www-form-urlencoded" \
  -d "grant_type=account_credentials&account_id=ACCOUNT_ID"
```

The call is a POST to `https://zoom.us/oauth/token`. The `Authorization` header is the word `Basic` followed by the base64 encoding of `CLIENT_ID:CLIENT_SECRET`. The content type is `application/x-www-form-urlencoded`, and the body sets `grant_type` to `account_credentials` along with the account ID. Kwame replaces the three uppercase placeholders with his own values.